**Our MCP server takes an API token in a header. Can I just drop it into `headers` in the Claude Desktop on 3P config?**

Don't. The `headers` field of a `managedMcpServers` entry is an object of name-to-value pairs meant for static routing and tenant headers, and the app sends them only to the server's own origin. A tenant label fits there:

```json
"headers": { "X-Tenant": "acme" }
```

Credentials don't belong in it. For your token, use the headers helper script: set `headersHelper` to the absolute path of an executable that prints a JSON object of HTTP headers on stdout. You can use both fields on one entry, because the helper's output is merged over the static headers.